**`end_turn`, `requires_action`, `budget_reached`: a response for each**

`end_turn`, `requires_action` and `budget_reached` are the `stop_reason.type` values on `session.status_idle`, the event showing that a Claude Managed Agents (beta) agent has stopped and awaits input.

- `end_turn`: the turn finished or you interrupted it. Send a `user.message` once there is more work.
- `requires_action`: at least one tool call, such as a custom tool call or a confirmation request, needs you. Answer every blocking call.
- `budget_reached`: tracked list cost hit the session's budget. Change the budget or remove it.